Model prompts, model responses, tool inputs and tool outputs are what the Claude API classes as content in the spans it exports to an OpenTelemetry collector. The definition matters for sizing on a telemetry destination, the beta organization resource that names the collector. Those four kinds of data are what gets measured and cut down per span, once `content_mode` is `content`, by the byte bound named `traces.max_content_bytes`.